The `name` field of `BetaManagedAgentsWebFetchURLSourceToolReference`, the Claude Managed Agents beta API object that names one tool in an "only" or "except" list, is a string with a minimum length of 1 and a maximum length of 128. Comparison is exact, which makes upper and lower case letters different. The two objects below therefore do not carry the same name.

```json
{"type": "tool_reference", "name": "web_search"}
{"type": "tool_reference", "name": "Web_Search"}
```